**`anthropic.APIError` in the reconnect loop**

`anthropic.APIError` is what the reconnect loop catches in a Python client for a Claude Managed Agents session with async tools, where the agent works while calls run. A `status_code` of 400, 401, 403 or 404 is re-raised. Other errors lead to a one-second sleep and a new stream, as does a stream that ends early with no error.

```python
while True:
    try:
        with client.beta.sessions.events.stream(session.id) as stream:
            ...  # handle events; return when the turn is over
    except anthropic.APIError as error:
        if getattr(error, "status_code", None) in (400, 401, 403, 404):
            raise
    time.sleep(1)
```